"How long will it take, and will people have anything to show for it?" A training coordinator at a logistics firm needs both answers before she adds an introduction to Claude to the onboarding calendar.

Claude 101 on Claude Academy gives her definite figures to plan with. The course has 13 lessons and takes 2.5 hours, so it can fill one morning or be split into shorter sessions. It includes 1 quiz and offers a completion badge. Since the course is the starting point for anyone bringing Claude into everyday work, it suits new hires. She can block out 2.5 hours per person, confirm that each participant has a Claude account on any plan, and ask them to finish the 13 lessons and the quiz.